**Design note: a read-only spend review tool**

This tool shows administrators of a Claude Enterprise organization the members' requests for higher spend limits, along with individual configured limits. It is built on the Spend Limits API, which is unavailable to Claude Console organizations. Because every call is a `GET`, the Enterprise Admin API key needs only the `read:spend_limits` scope. Examples use the Python SDK.

**Queue view.** The source of rows is `GET /v1/organizations/spend_limit_increase_requests`, which already orders results most recent first. The status selector maps to `status[]`, with values `pending`, `approved`, and `denied`, and the member selector maps to `actor_ids[]`. Requests from people who are no longer members are excluded by the endpoint, so the view should not be labeled a complete history.

**Request detail view.** One request is loaded by ID from `GET /v1/organizations/spend_limit_increase_requests/{id}`.

**Limit detail view.** When a record includes a `spend_limit_id` field, such as a row describing a member's effective limit, the tool opens the referenced row with `GET /v1/organizations/spend_limits/{spend_limit_id}`.

```python
client = anthropic.Anthropic()
limits = client.beta.organization.spend_limits

queue = limits.increase_requests.list(status=["pending"], limit=50)
request = limits.increase_requests.retrieve("slir_01AbCdEfGhIjKlMnOpQrSt")
limit = limits.retrieve("spl_01AbCdEfGhIjKlMnOpQrSt")
```

On a configured row, a `null` amount means only that no numeric limit is set, so the limit view displays "none". Telling unlimited from included-usage-only requires the member's effective row. All of these calls count toward the 60 requests per minute that the API's eight endpoints share per organization.